**Is Zoho Projects available as a connector for Claude, and where would I find it?**

Yes. Zoho Projects is listed in Anthropic's Claude marketplace at claude.com/marketplace/plugins/zohoprojects. It is an MCP connector, meaning that it gives an AI assistant a set of MCP tools to call, and the listing sums up its purpose as "Control Zoho Projects data and task operations through MCP tools." To set it up, open that marketplace page and select "Add to Claude", a link that opens in a new tab. The data that the connector covers includes projects, tasks, milestones and timesheets.